**Two ways to override a command's defaults**

A user who wants YAML output written to a file, rather than JSON on stdout, has two routes in one recommended design for distributed Claude Code slash commands. The first is arguments: `/command --format yaml --output file.txt --verbose`. The second is frontmatter in `.claude/plugin-name.local.md`:

```yaml
---
format: yaml
output: custom.txt
verbose: true
---
```

Without either, the fallbacks `${FORMAT:-json}`, `${OUTPUT:-stdout}` and `${VERBOSE:-false}` apply. The design is the sensible-defaults recommendation in the marketplace-considerations reference of the plugin-dev plugin's command-development skill.